**Schema question: should my table of Claude sign-in links be keyed by organization, and can one person have several rows?**

Key it by user, with one active row at most per user. In the beta for signing in with Claude, a sign-in connection is the lasting link between your OAuth app and a Claude account. It belongs to the individual user rather than to an organization, and any given user has at most one sign-in connection with your app.

Mind the condition: this holds for sign-ins that ask only for sign-in scopes. An organization linking your app for billing is a different arrangement, handled as a linked customer, so don't assume these ownership rules describe it.